**Q: I run FP&A for a mid-sized company and keep hearing about Claude. What could it actually produce for a finance team, beyond answering questions?**

Once Claude has access to your finance tools and files, it helps with four kinds of work. It can build reports and commentary from your own numbers, such as variance commentary, a board update, or a budget summary, delivered as a doc, slides, or a dashboard. It produces drafts your team finishes together: a reviewer edits directly or leaves a comment asking Claude to make the change. It follows templates and rules kept in a project, like a reporting template or account mapping. It also handles recurring jobs, such as a flash report after close or a weekly cash summary, saved as a skill or run on a schedule.